**Can I treat blank ports as "any port" in Claude Tag events?**

*Experienced with firewall logs, new to Claude Tag. Safe to render an empty `ports` or `methods` as a wildcard?*

Usually, yes. In the Activity Feed events `ccr_agent_proxy_rule_created` and `ccr_agent_proxy_rule_updated`, an empty `ports` means the domain entry matches every port, and an empty `methods` means it matches every method.

The wildcard reading fails if your organization uses a customer-managed encryption key or couldn't be checked for one. Those events keep their IDs but leave out details of the change, so fields such as `hosts` and `methods` are empty whatever was changed. There, a blank field tells you nothing about what the entry matches, and the renderer shouldn't print "any". The Claude Tag API is in beta, for Claude Enterprise organizations only.